**Briefing: how `/seo-audit` sorts keywords and where it expects them**

*Subject.* This briefing covers keyword handling in `/seo-audit`, the search engine optimization (SEO) skill of the Marketing plugin in Anthropic's anthropics/knowledge-work-plugins repository.

*Kinds of keyword.* The skill separates primary keywords, which are high-intent terms directly tied to the user's product or service, from secondary keywords, which are supporting terms and variations. It also seeks long-tail opportunities, defined as specific phrases with lower competition and clear intent, and question-based keywords such as "how to", "what is" and "why does" queries that mirror People Also Ask results.

*Ratings.* Relative demand is expressed as a search volume signal of high, medium or low. Competitiveness is expressed as keyword difficulty: easy, moderate or hard.

*Intent.* Every keyword opportunity receives one of four intent classes: informational, navigational, commercial or transactional.

*Evidence.* Connected SEO tools supply keyword data, search volume, difficulty scores and ranking positions automatically, and they show where the site is gaining or losing ground. Connected product analytics let Claude compare keyword targets with actual organic traffic, confirming which keywords bring visits and conversions.

*Placement on the page.* The split between primary and secondary keywords returns in the on-page audit. Each page should carry exactly one H1 tag, its top-level heading, and that tag should include the primary keyword. The H2 and H3 headings should follow a logical hierarchy and use secondary keywords where these fit naturally. In the body text, the primary keyword should appear within the first 100 words and then be used naturally throughout, without being over-stuffed.